# Questions and Answers: Product Discernment and Domain Knowledge

**What is Product Discernment?**
It is one of three types of Discernment, the competency of evaluating AI, in Claude Academy's AI Fluency Framework Foundations course. Product Discernment focuses on the quality of an AI's actual outputs, judged by accuracy, appropriateness, coherence and relevance.

**What should I ask when comparing several explanations from Claude?**
The course offers three prompts for this type. Decide which explanation has the most accurate information. Look for factual errors or misconceptions. Consider whether the amount of detail suits a person who is learning the topic.

**Does it matter how well I know the subject?**
Yes. The course's Expert Discernment exercise has you evaluate Claude's explanations in a field where you have expertise so that you recognize how that knowledge strengthens your critical assessment of AI outputs. At the end, you discuss with Claude, in the same chat, how a person lacking your expertise might struggle to tell a good explanation from a weak one.

**Is this evaluation still worthwhile with very capable AI?**
The framework's position is that human judgment and oversight benefit even the most advanced AI systems.

**Is checking the output enough?**
Product Discernment is one of three skills that work together. Process Discernment assesses how the AI approached the task, and Performance Discernment evaluates how it behaved during the interaction. The three in combination help keep an AI collaboration under the guidance of thoughtful human judgment.